**Q: Two cases seem to fit me. I restored `data/` from backup on an added Docker Compose host, and we also supply our own server certificate for this Claude Enterprise MCP tunnel. Which one wins?**

The first match wins, and your own server certificate is checked first, so copy in the current one with the copy command from certificate setup. The order is:

1. **Your own server certificate:** copy the current one.
2. **An added host:** copy the certificate from the first host.
3. **The first host:** renew from the deployment directory.

```bash
docker compose run --rm -T setup renew-cert --output=dir:/data --renew-before=720h
```

The update matters because a restored certificate can be expired. Create both containers again afterward. For a research preview tunnel, release 3.0.0 or later is required.